A request that ran on Claude Haiku 4.5 under API version `2023-06-01` could hold a thinking budget, an assistant prefill and sampling values all without error. Under another API version, Claude Haiku 4.5 keeps the budget and the prefill but loses the sampling parameters. Sent to Claude Haiku 5.5, the budget form `thinking: {type: "enabled", budget_tokens: N}` and the prefill each cause a 400. So do any `top_k` and a non-default `temperature` or `top_p`, and on `2026-10-21` even default values of those three fail.